Spend caps set by the customer are the mechanism that stops a linked customer's usage at a given amount in Claude Platform OAuth linked billing (beta). The usage figures on the Claude Console's User profiles page should not be used to cut a customer off at an amount the app owner picks. Those figures lag: they refresh about once an hour, and an individual request can take a few hours to show up.